AI-delivered therapy without a licensed professional is prohibited under a Maine law signed on April 13, 2026, according to Anthropic's AI Governance Currency Watch (`references/currency-watch.md` in the `ai-governance-legal` plugin). The same list, as of May 2026, records a Tennessee law under which the term "person" in the Tennessee Code excludes AI. The Maine therapy measure is LD 2082, and the Tennessee definition comes from SB 837.